**Who or what scores the output in a prompt evaluation**

The output of a prompt can be scored by a custom program, by a second AI model, or by people reviewing it by hand. Claude Academy's course on Claude with Google Cloud's Vertex AI names these three main approaches code graders, model graders and human graders, in that order. When the goal is to set two versions of an output side by side and compare them, the approaches that the course lists for that job are model graders and human graders.